A freelance designer named Tomasz has a prototype of a recipe site and a client who wants evidence that people can find the saved-recipes page. He knows what he wants to learn and can say it in a sentence or two, and he would like to turn that sentence into a running study and later read what came back.

With the UserTesting plugin for Claude, he can work in natural language from his AI chat interface. The plugin's Claude marketplace listing describes three things he can do this way. He can generate a test plan, he can configure and launch a test, and he can retrieve the results. Tomasz would describe his question about the saved-recipes page in ordinary words, ask for a plan, have the test set up and launched, and then ask for the results from the chat interface.